**Two ways to drag on the desktop**

Some drags need separate control over pressing and releasing. Claude can position the cursor with `mouse_move`, then press the left button there with `left_mouse_down` or release it with `left_mouse_up`; neither takes parameters, so the input is `{}`. A drag from one point to another needs only one call, with optional modifier keys in `text`:

```json
{ "start_coordinate": [200, 300], "coordinate": [600, 300] }
```

That input presses at the first point, drags to the second and releases. It belongs to `left_click_drag` in `computer_toolset_20260801`, the computer use toolset on the Claude API.